Superclock is a plugin listed in the Claude marketplace at claude.com/marketplace/plugins/superclock. Its listing describes it in one line: "Real alarms on your iPhone, set from a conversation." A person who adds Superclock to Claude can ask for an alarm while talking with Claude, and the alarm is set on that person's iPhone. The plugin bundles a connector, also called Superclock, with three skills.